# Protected files in Claude Approvals

Claude Approvals decides who has to approve a GitHub pull request, and when Claude may approve it, from a policy file named `.claude/approvals.yml`. Some files govern the review process itself, so editing one can weaken how later pull requests are checked. Approvals calls these *protected files*.

## The built-in list

- Every policy file, plus everything under `.claude/classifiers/`
- `REVIEW.md`, when it sits at the repository's root
- `.gitmodules`, `.gitattributes`, symlinks, and submodule pointers
- Any file called `CODEOWNERS`

Nothing outside this list should be assumed protected. The `.github` folder, `CLAUDE.md`, `AGENTS.md`, `.mcp.json`, and the remainder of the `.claude` folder are examples of files that need a rule of your own if they matter to you.

## The human requirement

How much protection a file receives depends on whether a rule *covers* it. A rule covers a file when its `paths` match, its mode is `enforce`, and it has a `verdict`.

| Situation | Approval needed |
| :- | :- |
| A rule covers the protected file | At least one person with write access |
| No rule covers it | Possibly one person, possibly nobody |
| A policy or classifier file changes in observe mode | Possibly one person |

In each case the person can be the pull request's own author.

## Claude's approval

Claude approves a change to a protected file under two conditions together: some rule applies to that file, and all the rules that apply say `approves`. A catch-all rule on `"**"` can count as the applying rule. Three kinds of change are outside this allowance altogether. A pull request that touches a `.gitattributes` file, a symlink, or a submodule pointer does not get Claude's approval, regardless of the policy's rules.